Three people at a payments startup ask the same question in one week. An engineering lead wants to know what is planned, a product manager wants to know what is slipping, and a sales enablement lead wants to know what is about to ship. Each wonders whether one Claude connection could serve all of them. The Dragonboat plugin in the Claude marketplace names all three groups as its users: product, engineering and go-to-market teams. According to its listing, these teams can work with live data and insight from Dragonboat itself and also from the tools synced into Dragonboat. That second part means information reaching Dragonboat from a synced tool is within scope too. Using it requires a Dragonboat account with MCP enabled, reached at `<your-account>.dragonboat.io/mcp`.